Sofia's teammate has a family wedding this weekend and is scheduled to be on call. Sofia is happy to take the shift, but she needs to find the right one and make the change official so that pages reach her instead.

The Rootly plugin for Claude includes `cover`, which lets a user offer to cover someone else's on-call shift. It lists the upcoming shifts on a team or schedule, and once the user picks one, it creates an override, a schedule change that places the user on the chosen shift. `cover` is a write action, and the override is created only after explicit confirmation. Sofia looks through the upcoming shifts, chooses the weekend one, and confirms; until she confirms, no override is created.